**Q: Do we have to accept the EFS terms to get the data retention exemption on Claude Platform?**

You don't. The exemption lets an organization that already has Legacy zero data retention (Legacy ZDR) use supported Covered Models, the models that require data retention, under Legacy ZDR. On Claude Platform, eligible organizations marked **Internal use** during setup receive it with or without the terms for Enterprise Frontier Safeguards (EFS, in beta).

The terms are what you accept for EFS itself or for Enterprise Data Controls. Eligibility limits still apply to the exemption: it won't switch Legacy ZDR on for you, and it covers only internal use organizations that don't have HIPAA readiness turned on. Products for people outside your company count as **Customer use** and fall outside it.